**Sent an Anthropic org invite to the wrong email address. Can I remove it via the API?**

You can if the invite is still pending. Anthropic's beta organization API has a Delete Invite operation, whose documented purpose is to delete a pending invite. Send an HTTP `DELETE` request with the invite's ID in the path:

```
DELETE /v1/organizations/invites/{invite_id}
```

Replace `{invite_id}` with the ID of the invite to remove. The path is identical to the one used by Get Invite, which retrieves an invite by ID with `GET`, so the `DELETE` method is what makes this call a deletion.